The Get chat messages endpoint of the Claude Compliance API, `GET /v1/compliance/apps/chats/{chat_id}/messages`, fetches one claude.ai chat for a Claude Enterprise organization. Its response holds the chat's metadata, such as `id`, `name`, `created_at`, `updated_at`, `deleted_at`, `href`, `model`, `organization_uuid`, `project_id`, `user` and `tags`, plus a `chat_messages` array sorted by `created_at`. The call needs a Compliance Access Key with the `read:compliance_user_data` scope.

```bash
curl --fail-with-body -sS \
  "https://api.anthropic.com/v1/compliance/apps/chats/claude_chat_01H5CWunD7RpVJ5bHa8RCkja/messages" \
  -H "x-api-key: $ANTHROPIC_COMPLIANCE_ACCESS_KEY" \
  -H "anthropic-version: 2026-10-21"
```